One engineer with Claude Code, a working product within 30 days, and 3 to 4 such projects under way at once: that is how Adalat AI prototypes for Indian courts. Court users get a living product to try, rather than designs to look at, and so give concrete, grounded feedback, according to CTO Arghya Bhattacharya. The group that works this way is the nonprofit's Zero-to-One Initiatives team.